Infor Industry AI for Claude, a plugin for people working in Infor M3, divides its coverage by role. For the buyer it provides a morning view and an impact analysis for delayed purchase orders (POs). The production planner gets at-risk manufacturing orders together with fixes. Rush orders are the part that it covers for the customer service rep.